**Q: I'm new to this. Apart from pulling up transcripts, does the GLG plugin for Claude have anything for finding experts, signing up for events or checking my own account?**

It has tools for each of those. The GLG plugin, which its Claude marketplace listing describes as bringing GLG's expert network into Claude, includes two tools for experts: Search Experts and Expert Profile. For events, it includes RSVP to Event. Two more tools, My Projects and My Account, are named for the user's projects and account. These five sit alongside the plugin's eight call and library tools, such as My Calls and Search Library, which brings the listed total to 13.